# Design note: rolling out the Claude Code GitHub Action across an organization

**Problem.** Quick setup (`/install-github-app`) and manual setup both handle a single repository per pass. We want the Claude Code GitHub Action in many repositories.

**Design.** The rollout has three parts:

1. Install the Claude GitHub App once at the organization level, for all repositories or a selected list.
2. Store the credential as an organization-level Actions secret, so no repository needs its own copy.
3. Add the workflow file to each repository that should run the action, or define the job once as a reusable workflow that each repository calls.

**Credential.** The shared secret will be a Claude Console API key that survives its creator's departure, specifically a service account key scoped to one Console workspace. We rejected an OAuth token because it is tied to the subscription of the person who ran `claude setup-token`.

**Alternative.** Workload identity federation, in which the workflow's GitHub OpenID Connect (OIDC) token is exchanged for Claude API access, stores no long-lived secret. It needs the `id-token: write` permission and these inputs:

| Input | Value | Optional? |
| - | - | - |
| `anthropic_federation_rule_id` | `fdrl_...` | No |
| `anthropic_organization_id` | Anthropic organization ID | No |
| `anthropic_service_account_id` | `svac_...` | Yes, the federation rule already targets a service account |
| `anthropic_workspace_id` | `wrkspc_...` | When the rule targets a single workspace |

**Exit plan.** If we remove the action, `ANTHROPIC_API_KEY` must be deleted from the organization-level Actions secrets as well as from any repository that has it. That deletion leaves the key itself valid, so retiring it means also deleting the key in the Claude Console.